**Q: Is every step of the Claude model × effort staircase walk capped on cost, or can it run away?**

Most of it is constrained, with one exception. The entry probe is budget-bounded because it is the top tier's cheapest cell, at low effort. After any cell passes the quality floor it becomes the incumbent, and the walk steps only into cells projected to cost less. The gap lies between those points. If the entry fails, the walk moves rightward along the top row to higher effort, and until the first pass there is no incumbent to compare against, so that stretch is cost-unbounded by construction. That spending is the price of the regime probe, which tests whether the eval is within the models' capability.